Council meetings, budget documents, strategic plans and procurement data tied to the Freedom of Information Act (FOIA) are the records one Claude marketplace plugin says it draws on to bring buying signals to go-to-market (GTM) teams. The coverage it claims across those records is 170,000+ public sector entities. That figure comes from Pursuit, whose plugin is listed on claude.com for sellers looking for public sector opportunities.